**Sometimes our defect reports are just "surface looks wrong" with no numbers attached. How does claude-for-manufacturing handle root cause work on those?**

The `root-cause-capa` skill degrades, meaning it continues with less analysis. The NCR (nonconformance report) contract in the claude-for-manufacturing plugin of anthropics/claude-plugins-official covers two related cases.

If `is_subjective` is true, the finding has been flagged as an opinion, such as "surface looks wrong". The skill then skips the computed pattern checks that need a measured characteristic, and it says why they were skipped.

If the `measurements` list is empty, the skill reasons from the condition as it was described. An SPC (statistical process control) drift check is not possible in that situation.